**For our access logs I want to record exactly which Claude Managed Agents agent requested a token. What in the JWT tells me that?**

Look at `agent_id` and `sub`, both set by Anthropic in the workload authorization grant (beta, available by request), the JWT that your token endpoint receives. `agent_id` is the ID of the agent making the call, and `sub` is an agent identifier built from `tenant` and `agent_id`:

```json
{
  "sub": "wimse://identity.anthropic.com/issuers/iss_abcdefghijklmnopqrstuv/agent/agent_011CYm1BLqPXpQRk5khsSXrs",
  "tenant": "iss_abcdefghijklmnopqrstuv",
  "agent_id": "agent_011CYm1BLqPXpQRk5khsSXrs"
}
```

One exception affects your logs: for an inline agent or an outcome evaluation, `agent_id` is the ID of the session's agent. Identify an agent by the combination of `iss` and `sub`.